On a museum's audio-guide tool, curators watch an agent write exhibit scripts that a checker sends back for rework. The developer wants two panels, one for what the agent is doing and one for how the checking is going. So far she scans the agent's text for the word "revising".

Claude Managed Agents (beta, header `managed-agents-2026-04-01`) already separates the two on the session event stream. In an outcome-oriented session, an agent iterates toward a described result while a grader scores it against a rubric. The `agent.*` events, such as messages and tool use, show the work toward that result and belong in the first panel. The `span.outcome_evaluation_*` events show how many iteration loops have run and the grader's feedback process, so they feed the second. Only outcome-oriented sessions emit the second group, which leaves that panel empty for an ordinary conversational session.